**What base URL should I configure in my client for managing Claude Tag's Slack channels and workspaces?**

Use `https://api.anthropic.com/v1/organizations/claude_tag`. Each channel and workspace path in the Claude Tag API begins with that prefix, and you append the endpoint to it. Listing workspaces with `GET /slack_workspaces`, for example, looks like this:

```bash
curl \
  "https://api.anthropic.com/v1/organizations/claude_tag/slack_workspaces" \
  -H "x-api-key: $ANTHROPIC_API_KEY" \
  -H "anthropic-version: 2026-10-21" \
  -H "anthropic-beta: experimental-claude-tag-2026-10-21"
```

Channel requests follow the same pattern, so `/slack_channels/{id}` becomes `https://api.anthropic.com/v1/organizations/claude_tag/slack_channels/{id}`. The API is in beta and available to organizations on a Claude Enterprise plan. Only the organization's primary owner can create the API key, in **Organization settings > API**.